# Glossary: identifiers you meet when using the advisor tool

These terms belong to the advisor tool of the Claude Messages API, which is in beta and needs the header `advisor-tool-2026-03-01`. The tool lets the executor model, the faster model doing the task, consult a higher-intelligence advisor model in the middle of generation.

**`advisor_20260301`.** The string that goes in the `type` field of the tool definition. The field is required and takes no other value.

**`advisor`.** The string that goes in the required `name` field. Applications can't pick their own name for this tool. The same word appears as `name` on the block that records a call.

**`server_tool_use`.** The block that the executor emits to call the advisor. An executor `text` block can come before it in the assistant's `content`. It carries an `id` such as `srvtoolu_abc123`.

**`advisor_tool_result`.** The block that follows `server_tool_use`. Its `tool_use_id` repeats the call's `id`, and more executor `text` can come after it as the task continues. Its `content.type` field says what came back.

**`advisor_result`.** The `content.type` of a successful call whose advice is plaintext.

**`advisor_redacted_result`.** The `content.type` of a successful call whose advice is encrypted. The advisor model determines which of the two success variants arrives, so an application that changes advisor models partway through a conversation should handle both.

**`advisor_tool_result_error`.** The `content.type` of a failed call, accompanied by an `error_code`.

**`max_uses_exceeded`.** The `error_code` returned for every further advisor call in a turn once the `max_uses` cap is reached. The executor keeps going without further advice.